Priyanka supports the software used by a university cancer lab. A researcher has asked her to add a biology connector to Claude, and before doing so she wants to write down exactly which functions it brings for the lab's internal wiki.

The connector is Owkin, whose page on the Claude marketplace lists eight tools:

- `list_cell_types`
- `list_cohorts`
- `features_description`
- `filter_slides`
- `get_histomics`
- `display_slide_thumbnail`
- `survival_analysis`
- `histoplus_help`

For context, Priyanka can add that the Owkin connector currently powers HistoPLUS, the agent whose name appears in `histoplus_help`. Owkin describes HistoPLUS as transforming H&E slides from the TCGA database into granular, queryable insights. With the eight names recorded, she can set up the connector through "Add to Claude" on the listing.